**Programmatic tool calling: many tool calls in one response**

Programmatic tool calling (PTC) on the Claude API lets Claude write code that invokes tools from inside the code execution environment, without a round trip through the model for each call. One response can hold many such calls. In the Claude Cookbook's Python PTC tutorial, published November 24, 2025 and run on `claude-sonnet-4-6`, the second API response contained eight `tool_use` blocks. Every one of them requested `get_expenses`, a mock function that returns an employee's expense line items for a quarter, and together they covered the engineering employees ENG001 through ENG008.